**Three servers, three lists to pin**

An agent on Claude Opus 5.6 uses tools from three MCP servers and already treats its history as append-only, never altering what it sent before. One item remains before it can consider itself unaffected by the prefix check, which models with preserved thinking run on returned thinking blocks. Every one of the three servers needs its tool list pinned. This additional requirement applies to code that uses the Claude Platform MCP connector.